# Decision guide: fix a blocked `/sandbox` change yourself, or ask an admin?

When the `/sandbox` command in Claude Code does not apply a change to Bash sandboxing (the sandbox that limits the write locations and reachable hosts of Claude's shell commands), some causes are yours to fix and one belongs to an admin. These questions sort them out.

**Does the error read `Sandbox settings can't be changed here`?** Then check where the settings come from before editing anything. The `/status` command has a **Setting sources** line, and the source named there is the one to fix. The keys involved are `sandbox.enabled`, `sandbox.autoAllowBashIfSandboxed`, and `sandbox.allowUnsandboxedCommands`.

| **Setting sources** shows | Who acts | Action |
| :- | :- | :- |
| `Command line arguments` | You | Drop the three keys from the `--settings` flag, then restart Claude Code |
| `Enterprise managed settings` | An admin | Change those keys in managed settings |

In the first row, removing the keys is only half of the fix, because the restart is also required.

**Does the error read `Sandbox settings not changed`, with a reason unrelated to invalid JSON?** You can handle this one, and you have a choice. Either restart Claude Code from a folder where you have write access, or write the `sandbox` keys into `~/.claude/settings.json`. The first route means switching to a different folder, and the second means editing a settings file by hand. Neither is the fix for a reason that starts with `Invalid JSON syntax in settings file`, which calls for repairing the JSON.

Of these cases, only `Enterprise managed settings` on the **Setting sources** line requires an admin.